# Troubleshooting: Claude Desktop won't accept an SSH host's key

Start by finding out which client makes the connection for the SSH remote session, the device's OpenSSH client or Claude Desktop's built-in SSH client, because they check host keys differently.

**"Couldn't connect to" appears, with "SSH host key verification failed" under View details.** With the OpenSSH client, this is what the user sees where `StrictHostKeyChecking yes` applies and `ssh` can't verify the host's key. Put the host's key on record, or distribute a host certificate authority.

**A fingerprint appears with a question about trust.** This is normal for the OpenSSH client when the key isn't on record and the app can show a prompt. If the user trusts the key, Claude Desktop writes it to the user's `known_hosts` file. A user whose own SSH configuration accepts new keys without asking never sees the question.

**A host that was on record is now refused.** With the OpenSSH client, a key that differs from the recorded one is refused, and changing `StrictHostKeyChecking` in the host's entry doesn't alter that. The check is skipped only when another SSH setting that applies to the host turns it off, such as `NoHostAuthenticationForLocalhost yes` for a host on a loopback address.

**A new host fails and no prompt appears.** The built-in client never offers to accept a new key. It needs the key as a plain entry in the device's `~/.ssh/known_hosts`, and it doesn't evaluate `@cert-authority` entries. Have the user connect once from a terminal, then add the host in the app.

On macOS and Linux with Claude Desktop 4.16336.0 or later, the OpenSSH client also refuses an unrecorded host when an application allowlist blocks the `claude-ssh-askpass` helper, which shows the prompts.